Someone who wants to discover live entertainment events around the world from within Claude can look to the Claude marketplace, where a listing built around Fever covers that purpose. It lets a person explore live entertainment experiences worldwide through Fever once it has been added to Claude. The name of that marketplace listing is Fever Event Discovery.